**Prefix check failures: changed content, disturbed blocks**

A prefix check is the Claude API's test on requests that send thinking blocks back to models with preserved thinking. It can fail for two kinds of reason. The first is changed content: `system`, `tools`, or an earlier message differs from what it was when Claude produced a block. The second concerns the blocks themselves: a thinking block positioned between other thinking blocks has been left out of the request or moved somewhere else.